`thread_created`, `thread_message_sent` and `thread_message_received` are the events that make delegation visible in a Managed Agents multiagent session. They arrive on the session event stream, so an orchestrator's work with its worker threads can be followed live. In the Python SDK the stream is opened through the `client.beta` namespace; here `session` is the team's session and `BETAS` is the value passed as `betas`.

```python
with client.beta.sessions.events.stream(session.id, betas=BETAS) as stream:
    for ev in stream:
        print(ev.type)
        if ev.type == "session.status_idle":
            break
```